Questions like "how should we classify this person", "is this a vendor or a temp" or "we want to bring on a contractor" are the intended triggers for one skill in the employment-legal plugin of Anthropic's claude-for-legal repository. A user can describe the proposed arrangement right after the command, or type the command alone and let the skill request the details. That skill is worker-classification, and the bare invocation looks like this:

```
/employment-legal:worker-classification
```